**Q: I'm new to this and filling in `terraform.tfvars` for Claude Gateway on Cloud Run. What basics go in it, and do I really need the OIDC secret now?**

For the Terraform example in the anthropics/claude-code repository (`examples/gateway/gcp/terraform/`), the basic values are `project_id`, `region`, `image_tag` and `oidc_client_secret`. You set `image_tag` after you have built and pushed the gateway image, which happens between the targeted apply and the full apply.

`oidc_client_secret` is required. Terraform creates both the secret and a version of it from the value you give. The Cloud Run service mounts the `latest` version of that secret, so if no version exists, the deploy fails.